**`Shift+Tab` and the mode selector in Claude Code**

`Shift+Tab` is the key combination that cycles through permission modes in the Claude Code CLI. A permission mode is the session's baseline approval behavior, such as `default` or `plan`. In VS Code, Desktop, and claude.ai, the control for the same job is the mode selector, where you pick the mode you want.